The Claude Sonnet 5.6 entry in Anthropic's system prompts release notes contains the system prompt that the model uses on claude.ai and the Claude apps. A system prompt is the set of instructions a model receives ahead of the conversation. The entry is located at https://platform.claude.com/docs/en/release-notes/system-prompts/claude-sonnet-5-6. Its stated scope is those Anthropic products, claude.ai and the Claude apps, and it is specific to this model version.